**Q: I figured a compromised MCP tunnel in Claude Enterprise meant renaming our Argo CD Application for the replacement. Is that required?**

It isn't. When you reuse your Helm values, keep the Application's name, which is safe to reuse because its stack is stopped. After the Owner creates the new tunnel and before you install:

1. In the Application, change `tunnel.id` and `tunnel.domain`, and set `tunnel.connectTokenSecret` to the new token's Secret.
2. Record your current `setup.skip` value, then set `setup.skip: false`.

Once the first sync succeeds, restore the earlier `setup.skip` value and automated sync, which you turned off when stopping the old stack.

Helm values from a tunnel whose banner said "This is a beta tunnel" aren't reused.